The Claude Messages API (`POST /v1/messages`) returns `storage_not_ready` in `error.details.error_code`, with HTTP status 503, when the workspace's storage isn't ready. Try the request again in a minute. If the storage still isn't ready after 10 minutes, check its status under Storage destinations in the Claude Console, and then contact your Anthropic account team.